`group` identifies which rate limit group an entry from Claude's Rate Limits API applies to, and no entry lacks it. It always holds `type`, one of the `group_type` values, and `id`, an opaque string prefixed with `rlg_`. Entries of type `model_group` add `display_name`, Anthropic's current label, which is meant for display only and might change.

```json
"group": {
  "type": "model_group",
  "id": "rlg_01Kd5wMv8nSq2LcXy6tRfJ4b",
  "display_name": "Claude Opus 4.x"
}
```